**What do I persist after a fallback succeeds?**

*A developer designing a conversations table:* My Python code tries `claude-haiku-5-5`, then `claude-sonnet-5-5` if the first refuses. I save the messages. Is there anything else from the response that belongs in the row?

*Answer:* Add a column for the model. The final response's `model` field identifies which one produced the reply. When Claude Haiku 5.5 declines and Claude Sonnet 5.5 answers, this line at the end of the loop:

```python
print(response.model, response.stop_reason)
```

prints:

```text
claude-sonnet-5-5 end_turn
```

Save `claude-sonnet-5-5` with that conversation, then read it back and pass it as `model` for every later turn. The conversation stays with the model that answered instead of starting over at the top of your list.